**How `deniedMcpServers` entries expand variables**

`deniedMcpServers`, Claude Code's MCP denylist, expands `${VAR}` references from the environment Claude Code started with plus `env` values from managed settings. A variable with no startup value and no `:-default` is filled from settings files outside the repository, such as user or managed settings, which only ever widens what the entry matches. If expansion changes a URL entry's scheme, host, or path scope, the denylist entry still matches. These rules require Claude Code v2.1.219 or later.